**Calendly in Claude: which tools create, edit or look up Event Types? Exact names, please.**

Four tools on Calendly's Claude marketplace listing carry names for those basic Event Type operations:

```
event_types-create_event_type
event_types-update_event_type
event_types-list_event_types
event_types-get_event_type
```

Each name starts with the prefix `event_types-`, followed by the action: create, update, list or get. The list tool ends in the plural `event_types`, while the other three end in the singular `event_type`. The first two match the listing's statement that users can "create and update Event Types" through simple conversations in Claude. Three more tools share the prefix, and their names concern available times and availability schedules.